**Where do I see what's going on with the connector I submitted to Anthropic's directory? I'd like to know if a reviewer left comments.**

Look in the same place you submitted it: the developer portal at claude.ai/directory/manage. Your Connectors Directory submission's status is shown there, along with any reviewer feedback.

There may be no reviewer comments to read. Anthropic scans every MCP connector submission automatically for policy compliance and by default approves it as a Community connector, while only some submissions also get a review from a person. When the portal shows your connector as approved, select **Publish** on its page to list it. The exception is a listing that uses an option under **Users connect to different URLs**, which needs the **Verified** label before publication.